**How do I get real names instead of "custom" in Claude Code cost metrics?**

*Hi all! My cost breakdown is full of rows labeled `custom` and `third-party`, which doesn't tell me which of our agents or MCP servers is expensive. Can I unmask them?*

Those are placeholders. On Claude Code's OpenTelemetry cost counter, `claude_code.cost.usage`, five attributes can swap a name for `"custom"` or `"third-party"`: `agent.name`, `skill.name`, `plugin.name`, `mcp_server.name`, and `mcp_tool.name`. To have them report the actual names, set this variable before starting Claude Code:

```bash
export OTEL_LOG_TOOL_DETAILS=1
```

A related attribute, `marketplace.name`, isn't among the five. It is emitted only for official-marketplace plugins whether or not you set the variable.